**Q: I loop over the SDK's `query()` with `for await` and bail out early once I have what I need. I always assumed that leaks the subprocess. Does it?**

Claude Code 2.1.101 (April 10, 2026) addressed that case. The release improved the SDK's `query()` to clean up its subprocess and its temp files in two situations, both written in JavaScript/TypeScript syntax:

- when the consumer uses `break` to leave a `for await` loop, which is your early exit
- when the consumer uses `await using`

So with that improvement, breaking out of the loop triggered cleanup of both the subprocess and the temporary files. Your assumption fits the behavior from before 2.1.101.